Cogent's agents, which use Claude as their reasoning layer, prioritize vulnerabilities by assessing real-world exploitability, how critical the affected asset is to the business, whether it is exposed to the internet, and what compensating controls are already in place. The output is a ranked list reflecting actual business risk. The Cogent case study on claude.com contrasts this with traditional risk scoring, which assigns severity based on the vulnerability itself rather than its environment, even though a large enterprise typically faces millions of vulnerability-asset combinations at any given time.